**Why can teammates only comment on my artifact?**

*Question:* Added three teammates to a custom artifact in Claude, a weekly priorities list. They can leave comments but can't add their own items. Bug?

*Answer:* It's the starting access level. People you add to a shared Claude artifact can comment at first. To let teammates in your organization add and change the shared entries alongside you, open Share and give them more access. Shared entries are the items people enter that the artifact saves, so your list also has to be set up to save them. That feature needs a paid plan, and you turn it on by telling Claude what the artifact should keep.